**I'm new to this. When a Zoom virtual agent does a support handoff inside my Android WebView, how is my app supposed to hear about it?**

The Zoom plugin in Anthropic's knowledge-work-plugins repository shows a handoff relay for this in its Android virtual-agent example. A Kotlin function named `injectHandoffFunction()` uses `webView.loadUrl(js)` to inject a JavaScript listener for the `support_handoff` window event:

```kotlin
private fun injectHandoffFunction() {
    val js = """
        javascript: window.addEventListener('support_handoff', (e) => {
            AndroidHandoff.handleHandoff(JSON.stringify(e.detail));
        });
    """.trimIndent()
    webView.loadUrl(js)
}
```

Once `support_handoff` fires, the listener calls `AndroidHandoff.handleHandoff(JSON.stringify(e.detail))`. What gets relayed is the event's `detail` property converted to a JSON string, not the entire event object.